Factory, which builds autonomous software engineering systems called Droids, split its work between two Claude 3 models, as Anthropic's case study described. Claude 3 Opus handled tasks requiring heavy reasoning and complex decision-making. Claude 3 Haiku handled high-volume tasks that still required good reasoning but needed to be very fast. The combination let Factory build systems for the ambiguity and complexity of large-scale software development.